A museum's audio-guide team keeps its tooling in YAML and wants to load a list of agents into it without stitching separate documents together. The `ant` CLI for the Claude API produces what they need with `--format yaml`: the items of a list, or the events of a stream, form one YAML list that a YAML parser can read.

```bash
ant beta:agents list --format yaml
```

Sometimes the team only wants bare names for a shell loop. `--transform` selects a field from each item with a GJSON path expression, and adding `--raw-output` to `--format yaml` makes the selected strings print as plain lines instead of as a YAML list.

```bash
ant beta:agents list --transform name --format yaml --raw-output
```

Both commands use the `beta:` prefix because agents are in beta.